Ask Aya, the National Domestic Workers Alliance's AI support tool, is governed through three councils: one for nannies, one for cleaners, and one for home care workers. Each is made up of elected worker representatives from across the country. All of them participate in an AI working group, and the councils shape product decisions monthly. Chief Strategy and Impact Officer Alistair Stephenson said, "It's not a feedback afterthought," describing the councils as baked into the organization's working cycles.